`processWrapper` is a named, top-level Claude Code settings key that carries the same value as the `CLAUDE_CODE_PROCESS_WRAPPER` environment variable: the absolute path of a corporate launcher for the processes Claude Code starts from its own binary.

```json
{
  "processWrapper": "/opt/corp/launcher"
}
```

It is meant for organizations that push settings as individual keys rather than an `env` block. The key requires Claude Code v2.1.210 or later; earlier versions ignore it without an error. When both forms are set, `CLAUDE_CODE_PROCESS_WRAPPER` takes precedence.